History-trimming code that discards thinking blocks with no content can cause trouble on Claude Sonnet 5.6, and so can an MCP server whose list of tools changes during a conversation. Either one can fail the Messages API check that nothing before a returned thinking block has changed. For the same reason, a migration step that modifies tools, such as adopting the computer use toolset, belongs in fresh conversations. The default result of a failed check is a 400 error, "bound to a different conversation".